Finding an Outreach sequence by its name from Claude is the job of the tool `sequence_search_by_name`. Searching emails falls to `emails_search`, and fetching Kaia meetings is handled by `fetch_kaia_meetings`. All three come with the Outreach plugin for Claude, listed in the marketplace on claude.com, alongside twelve other tools that look up prospects, accounts, opportunities and users.